"Company context", as the Common Room plugin's compose-outreach skill defines it, is what the user's company sells and who it sells to (its ICP). The skill tells Claude to load it only when a step uses it for fit, ICP or positioning, and not for plain lookups. The first place to look is `Me.company`, which gives the company's name, domains and a summary. If that is empty, Claude looks the company up as an Organization and then searches the web. When neither helps, it asks the user, once per session.